# Troubleshooting: an MCP webhook refresh left the old subscription running

**Applies to:** webhook delivery under SEP-3415, the MCP Events Extension proposal (created 2026-10-05, status Final).

**Symptom.** A client moved its receiver to a new URL and sent that URL in its next `events/subscribe` call. Events now reach both the old and the new endpoint. The same thing happens when the client changes `arguments` or the event `name`.

**Cause.** The server identifies a webhook subscription by its subscription key, `(principal, delivery.url, name, arguments)`. It upserts by that key on subscribe, looks up by it on unsubscribe, and uses it to keep tenants apart. The principal is the server's canonical identifier for whoever authenticated, such as an OAuth `sub`, an API key ID or a service-account name. `arguments` match by canonical-JSON equality, and no client-generated `id` ties two calls together. All four parts are immutable, so the call with a new URL addressed a second subscription and left the first one unchanged.

**Fix.** Call `events/unsubscribe` with the old values, and call `events/subscribe` for the new ones. The parameters for the teardown name the old subscription:

```jsonc
{
  "name": "incident.created",
  "arguments": { "severity": "P1" },
  "delivery": { "url": "https://proxy.example.com/hooks/client123" }
}
```

Immutability prevents a case in which `name` or `arguments` change in place while an upstream listener that the server provisioned stays bound to the old values.

**Related case: a new signing secret.** `delivery.secret` is outside the key, so changing it needs no teardown. Supplying a new value on a refresh replaces the old secret. The server SHOULD sign with both secrets (Standard Webhooks multi-signature) for a short grace window, so that deliveries already in flight verify under either one.